**How do I turn thinking off on Claude Fable 5.2?**

*On Claude Opus 5 I send `thinking: {type: "disabled"}` to keep token use down. The same Messages API request fails on `claude-fable-5-2`. What's the new way to disable it?*

There isn't one. Adaptive thinking, where the model determines when and how much to think, is always on for Claude Fable 5.2, and `thinking: {type: "disabled"}` gets a 400 error at any effort level. Delete that setting, then make three adjustments:

- Use a lower effort level to control token spend. The default on Claude Fable 5.2 is `high`.
- Reconsider `max_tokens`, because it covers thinking plus response text.
- Pick content blocks by their `type`. Positional reads such as `content[0].text` assume text comes first, but `thinking` blocks come ahead of it.